**Am I right that the whole wiki build in the knowledge-wiki quickstart happens inside a single Managed Agents session?**

Yes. In the knowledge-wiki quickstart from anthropics/claude-quickstarts, the build is one Claude Managed Agents session running one dynamic workflow, and that workflow is described in one message. The run hands each batch of documents to an extractor. A resolver then works on the top gaps that the extractors flagged. Consolidation comes last and has two roles: analyzers compare what was filed against the documents, and an organizer tidies the whole wiki.